**Two file IDs: how mounted files live and die in Claude Managed Agents**

A file that reaches a Claude Managed Agents session exists twice. The first instance is the original, which you create by uploading. The second is a copy that the platform makes at session creation and scopes to that session. The TypeScript below (beta SDK namespace) produces both.

```ts
const uploaded = await client.beta.files.upload({ file })
// uploaded.id         -> the original file
const session = await client.beta.sessions.create({
  /* ... */
  resources: [{ type: 'file', file_id: uploaded.id, mount_path: '/data.csv' }],
})
// session.resources[0].file_id !== uploaded.id  <- different IDs
```

The request names the original: `file_id: uploaded.id` goes into a resource of type `'file'`, alongside a `mount_path` that must be an absolute path. The response names the copy: the `file_id` on `session.resources[0]` is a new identifier. Code that expects the session to echo back the uploaded ID will find a mismatch, and that mismatch is normal.

The two instances also end differently.

| Instance | ID found at | How it is removed |
|---|---|---|
| Original upload | `uploaded.id` | Remains until you call `files.delete(uploaded.id)` |
| Session-scoped copy | `session.resources[0].file_id` | Garbage-collected together with the session |

Cleanup code therefore has one job and one non-job. It doesn't need to delete the mounted copy, since that goes away with its session. It does need to delete the original if the upload is no longer wanted, because the end of a session leaves the original in place. The ID to pass for that deletion is the one returned by the upload, so store `uploaded.id` when you receive it.